**`ConfigChange`, `InstructionsLoaded` and `FileChanged`**

`ConfigChange`, `InstructionsLoaded` and `FileChanged` are file-related hook events that exist only in the TypeScript Claude Agent SDK. `ConfigChange` triggers your callback when a configuration file changes, for example to reload settings dynamically. `InstructionsLoaded` triggers it when a `CLAUDE.md` or rules file is loaded into context, for example to audit which instruction files load. `FileChanged` triggers it when a watched file is modified, created or deleted, for example to reload configuration when project files change.